Pattern recognition and anomaly detection is a fraud capability in Anthropic's financial services guide to building autonomous AI agents that extends beyond traditional rule-based systems. Claude uses Bedrock's batch inference to analyze historical data in Amazon Simple Storage Service (Amazon S3), identifies emerging fraud patterns, and deploys those insights through real-time monitoring agents. The system also takes in unstructured data, namely customer communications, social media signals and dark web intelligence, which the guide says creates an adaptive fraud detection network.